Some organizations in a Claude Enterprise tenant keep the Compliance API enabled even after their parent organization, which centralizes identity, SSO, and SCIM, disables it. These are the linked Claude Console organizations that have Enterprise Frontier Safeguards. With the parent's API off, they can use only a limited set of Compliance API endpoints, such as `GET /v1/compliance/activities`, and only with a credential restricted to their own organization.